A warehouse software developer has written a loop that calls Claude repeatedly while it checks stock. He handles "finished" and "wants a tool", but has no plan for a reply that ends any other way.

The conversation loop in the Claude Cookbook recipe "Tool search with embeddings" (November 24, 2025) gives him a model to copy. It uses the Anthropic Python SDK and branches on `response.stop_reason`, the field that says why Claude stopped. On `end_turn` it prints the final text and finishes. On `tool_use` it runs the requested tools and goes around again. Any other value prints "Unexpected stop reason" and breaks out of the loop.

```python
if response.stop_reason == "end_turn":
    # print the final text blocks
    break

if response.stop_reason == "tool_use":
    ...  # run tools, append results
else:
    print(f"\nUnexpected stop reason: {response.stop_reason}")
    break
```

These checks sit inside `for turn in range(max_turns)`, and `max_turns` defaults to 5.